**Q: For our codebase a missed bug hurts far more than a false alarm. How do I put that preference into words for Claude Sonnet 5's reviews?**

State the trade-off to the model outright. The recommended code-review prompt for Claude Sonnet 5 includes a sentence that does this:

```text
Your goal here is coverage: it is better to surface a finding that later gets filtered out than to silently drop a real bug.
```

Coverage here means reporting everything found instead of trimming the list. The sentence tells Claude Sonnet 5 which mistake to prefer: an extra finding that gets removed later is acceptable, and an unreported real bug is the worse outcome. In the full prompt it follows an instruction to report every issue, including uncertain and low-severity ones.